Keep the old turns or delete them: both are options after the Claude Messages API summarizes a conversation, with one exception. If the application uses async tools, retaining the originals is the only choice that is always safe, because a call may be unfinished where the summary was written. Otherwise the client may drop earlier messages and start from the summary. Either way, the API skips all content placed before the `compaction` block, which threshold compaction (beta `compact-2026-01-12`) returns.